Priya runs a bakery and has asked Claude to mock up a menu flyer and a loyalty card. She wants to adjust the result herself but can't tell how the pieces fit together, or why a price seems to sit inside a larger block.

She is working in Claude Design, the feature for creating visual work by chatting with Claude. It is available on Free, Pro, Max, Ultra, Team, and Enterprise plans. A design there is a canvas of artboards. Each artboard holds layers, such as text, shapes, and images, and a layer can hold other layers inside it. That nesting explains how a price can sit within a block: one layer contains another.

The keyboard controls follow the same structure. Priya presses Tab to reach an artboard's title, presses Return (Enter on Windows) to go inside to its layers, and presses Return again on a layer that holds others.